Platform engineer Nadia writes her auto mode configuration by hand and has no use for Claude Code's drafting help. She set `disableBundledSkills`, expecting the setup command and its "Teach auto mode about your environment?" dialog to vanish, yet both remain.

`/auto-mode-setup`, which drafts the `autoMode.environment` entries that tell auto mode's classifier what infrastructure to trust, is a built-in command rather than a bundled skill. That is why `disableBundledSkills` doesn't turn it off. A `skillOverrides` entry still applies to it, and turns off both the command and the offer. Nadia adds this to `~/.claude/settings.json`:

```json
{
  "skillOverrides": {
    "auto-mode-setup": "off"
  }
}
```

Had she wanted to silence only the offer and keep the command, selecting **Don't show again** in the dialog would have been enough.